A chief technology officer at a large enterprise is planning to give an AI coding assistant to many teams and wonders whether handing out access will be enough. Justin Spratt, Executive, AI Partnerships at Quantium, the AI and data analytics company headquartered in Australia, spoke to this when Anthropic asked him about Claude Code rollout at enterprise scale. He said Quantium was in conversations about enterprise rollouts at scale, and that the work meant helping the client redesign how they build software with AI in the loop. His reason was that clients' existing delivery cycles weren't designed for it. In Spratt's view the order matters: "Once you do that strategy work, the adoption follows."